Amara's pull request to the Anthropic C# SDK silences several compiler complaints about possibly missing values, and it exposes an internal dictionary that she labelled read-only. She wants to know what a reviewer will say.

The style notes in CLAUDE.md, the contributor guide of anthropics/anthropic-sdk-csharp, put type safety first. Null-forgiving `!`, casting around the compiler, `object` or reflection, and raw JSON where typed models exist are occasionally necessary but usually a sign to restructure. One suggested route is to pattern-match once and pass the validated value on.

Her dictionary is a problem too, because a mutable collection exposed through a read-only interface can be cast back and changed. She should wrap it in `ReadOnlyDictionary`, as `SseAggregator` does, or use the frozen collections the models use.